**Uplift, transform and reimagine compared**

Anthropic's article "How to prepare for AI-driven code modernization projects" (September 23, 2026) sorts modernizations into three types. The desired end state, which the article calls the target, determines which type a team is doing.

| | Uplift | Transform | Reimagine |
|---|---|---|---|
| What it is | Same-stack version bump | Cross-stack rewrite that keeps behavior fixed | Greenfield rebuild on a new architecture with modified behavior |
| Example | C++11 to C++20 | COBOL to Java | None given |
| Choose when | The stack is fine but the version has fallen behind | The stack is the problem and the behavior is trusted | The behavior needs to change alongside the code |
| Target | A runtime version and package set | The uplift target plus language, frameworks and architectural conventions | The transform target plus a written behavioral spec |

Each target contains the one before it. Signs that a version has fallen behind, and so signs of an uplift, include end-of-life runtimes, unpatched security issues and dependencies that can no longer be upgraded. At the other end, the behavioral spec for a reimagine should be detailed, written down and agreed with user groups.

The choice of type is often debated inside an organization. In the experience of the authors, who write as Anthropic forward deployed engineers, the people closest to production want the stack swapped with behavior held constant to contain risk, which is a transform. Engineers who have lived with the codebase and want to pay down tech debt, along with business stakeholders who have new requirements to name, often favor a reimagine. The authors call both positions reasonable. They warn that an unresolved choice comes back later as an argument over whether a given change is "correct," so early consensus adds friction at first but streamlines the project as a whole.